**I already parse Claude API errors. Do I need a second parser for the Compliance API?**

No, the Compliance API uses the standard Claude API error format. A failure arrives with a non-2xx status code, a `request-id` response header, and a JSON body whose `error` object contains `type` and `message`:

```json
{
  "error": {
    "type": "permission_error",
    "message": "Missing required scopes. Got: ['read:compliance_activities'] Needed one of: ['read:compliance_user_data', 'read:org_audit']"
  }
}
```

Make sure the parser also captures `request-id`, which is a header and won't appear if you save only the body shown above. Its value goes into any escalation you send to support. Some responses also carry a code in `error.details.error_code`, which tells apart errors that share a status and type.